# Questions and Answers: Getting the Final Result of an MCP Task

The answers below describe SEP-2663, the MCP Tasks Extension proposal (created 2026-04-27, Final; a historical record, with the current specification authoritative).

**A `tools/call` response came back with no tool output. What is it?**
If `resultType` is `"task"`, it is a `CreateTaskResult`, a handle for work that continues asynchronously. The task fields appear directly in the JSON-RPC `result` object:

```json
{
  "resultType": "task",
  "taskId": "786512e2-9e0d-44bd-8f29-789f320fe840",
  "status": "working",
  "statusMessage": "The operation is now in progress.",
  "createdAt": "2025-11-25T10:30:00Z",
  "lastUpdatedAt": "2025-11-25T10:40:00Z",
  "ttlMs": 60000,
  "pollIntervalMs": 5000
}
```

**How long does the client keep calling `tasks/get`?**
It SHOULD go on until the task reaches a terminal status or until it calls `tasks/cancel` itself.

**What if the client process restarts in the middle?**
Polling can resume as long as the task ID survived, which is why clients SHOULD persist task IDs to durable storage.

**Where does the output appear?**
Once the status is `completed`, the request has finished successfully and the task's `result` field contains the output.

**What shape does that output have?**
It mirrors the result type of the original request. For a task that began as a `CallToolRequest`, the `result` field of the `CompletedTask` has the `CallToolResult` structure.

**Does `completed` mean that the tool had no error?**
No. Tool calls that return a result with `isError: true` also end as `completed`, so a client that cares about tool-level errors checks `isError` inside `result`.